Two weeks was enough to finish a project that the client's chief technology officer had estimated at 4-8 months. The company that delivered it was Headstart, a software developer that uses Claude for most coding tasks. Anthropic's customer case study on Headstart reports the project alongside a broader claim, that Claude lets the company quote timelines 10x faster than industry standard and consistently meet them.